**Q: I'd like to log how many times Claude searched the web for each request. Do I have to count content blocks myself?**

No, the Messages API reports the count for you. Read `usage.server_tool_use.web_search_requests` in the response. It sits in the `usage` object next to the token fields:

```json
{
  "usage": {
    "input_tokens": 105,
    "output_tokens": 6039,
    "cache_read_input_tokens": 7123,
    "cache_creation_input_tokens": 7345,
    "server_tool_use": {
      "web_search_requests": 1
    }
  }
}
```

This response made one web search. Because searches are charged in addition to tokens, log `web_search_requests` together with `input_tokens`, `output_tokens`, `cache_read_input_tokens` and `cache_creation_input_tokens` so that your records include both kinds of usage.